In its synthesis step, the Common Room plugin's call-prep skill produces four things for an upcoming call. The first is the call objective: discovery, demo, expansion, renewal or QBR. The second is 3–5 talking points, each grounded in a specific signal and, when company context (what the user's company sells and to whom) is available, tied to the user's product. The third is 2–3 likely objections or topics the customer may raise. The last is a recommended outcome for the call.